**A grayed-out menu entry at a company using another provider**

Mei's employer runs Claude Desktop through a third-party provider. She works in the Code tab on Windows with her session inside a WSL 2 distribution, known as a WSL session. When she opens the **+** menu, **Connectors** is gray and can't be selected.

The cause is her app version. With a third-party provider, the **Connectors** entry is grayed out in Claude Code Desktop WSL sessions before Claude Desktop v7.37095.0. It is usable in v7.37095.0 and later. No setting turns connectors on for a WSL session, so Mei checks her version and, if it is earlier, updates in the way that fits her install:

- Select **Help > Check for Updates…**.
- If that menu item isn't there, ask the administrator to update Desktop.
- For a Microsoft Store install, update in the Store.